Stop and Escape in Claude Code for VS Code were changed in version 2.1.286 to end only the current turn. Background agents keep running, and they can be stopped one by one from the agent map. The same release changed the "✻ Claude Code" status bar item to show in every window, so Claude can be opened when no file is open.